A property-management app drafts tenant notices with Claude on Amazon Bedrock. To record which landlord each call belongs to, a developer using an earlier Python SDK version on `bedrock-runtime` adds `user_profile_id` to the request body through `extra_body`. He fills it with the landlord's email address, and the call comes back as a `400`.

The field expects the ID of a user profile, created for an end customer so that requests can be attributed to them. For Bedrock, profiles are created in an organization on the Claude API or on Claude Platform on AWS. On the requests that can carry a user profile ID, Amazon Bedrock rejects a malformed one with a `400`. The developer should create a user profile for each landlord, store its ID, and put that value in `user_profile_id`. The request must come from an AWS account linked to the organization that creates the profiles.